**`availableModels` and group configurations**

`availableModels` is the list in Claude Code server-managed settings that limits models, and with group configurations (Enterprise plans, not yet with HIPAA enabled) its reach depends on where a session runs. Local Claude Code sessions follow the model limits of the member's group. Cloud sessions follow the list in the catch-all, the configuration for members matching no group configuration. With no catch-all, they use the organization-wide configuration's list, even in group-based mode. A catch-all that leaves out `availableModels` means members aren't limited by that list in cloud sessions.